**An empty skill listing is valid, a missing method is not**

Returning zero skills is permitted when a host asks an MCP server for its Agent Skills (instruction folders built around `SKILL.md`). Leaving the enumeration method unimplemented is not permitted for a server that has declared skills support. SEP-2640, the Model Context Protocol Skills Extension proposal from 2026-04-23 (Final, historical record), sets both rules. The required method is `skills/list`, and the declaration that makes it mandatory is the extension named `io.modelcontextprotocol/skills`.